A single successful acknowledgement, meaning any `2xx` response, restarts the failure window of a Claude Managed Agents (beta) webhook endpoint. That works because Anthropic measures the duration of unbroken failure instead of counting failed deliveries. If no success interrupts the failures for a sustained period, the endpoint is set to `disabled`. The `disabled_reason` for this case is `auto-disabled after sustained delivery failures`.